When a user of Anthropic's legal plugins is working on a task for which a community skill exists, the legal-builder-hub plugin can point that out. It also suggests skills to try by looking at recent activity in the user's other plugins. At the end of the cold-start interview, Claude asks "Want that on or off?" about these nudges. The command behind them is `/legal-builder-hub:related-skills-surfacer`, from the anthropics/claude-for-legal repository.